**Slow outliers on the Claude API: which fix?**

It depends on why those tasks are slow, so diagnose first. If they are doing long work, use limits and signals. If the cause is variance, use hedged requests, which launch a second attempt once a task reaches a deadline. If they stall, look at retry settings, rate-limit headroom and moving compaction off the user's path. Two of these fixes have a price. A stop that fires costs you an answer, and a hedge adds a second attempt's cost for each task that reaches the deadline. The typical wait and the slow tail respond to different levers, so improving one won't necessarily move the other.